On a logistics help desk, a dispatcher reports that the assistant says a shipment tool finished, yet nothing was scheduled. The developer of the Model Context Protocol (MCP) client finds that her code treats any JSON-RPC `result` as the finished work.

What arrived was an `InputRequiredResult`, part of the Multi Round-Trip Requests (MRTR) pattern in the MCP 2026-07-28 specification. It is a type of `Result`, so it comes back in the `result` field, marked with `"resultType": "input_required"`. It means additional input is needed before the request can be completed.

```json
{
  "jsonrpc": "2.0",
  "id": 1,
  "result": {
    "resultType": "input_required",
    "requestState": "AEAD-protected blob"
  }
}
```

Two fields are optional: `inputRequests`, a map of requests the client must fulfill, and `requestState`, an opaque string meaningful only to the server. Her client should check `resultType`, fulfill any listed requests and retry the call.